**Q: I remember Claude Code shelling out to `cat` and `grep` for everything. Did anyone ever address that?**

A: Two releases in early 2026 worked on it. Claude Code 2.1.21 (January 28, 2026) improved Claude to prefer the file operation tools Read, Edit and Write over the bash equivalents `cat`, `sed` and `awk`. A week later, Claude Code 2.1.31 (February 4, 2026) improved its system prompts to guide the model more clearly toward the dedicated tools Read, Edit, Glob and Grep instead of `cat`, `sed`, `grep` and `find`. The stated effect of the second change was a reduction in unnecessary bash command usage. Both were described as preference and guidance improvements, not as a block on those shell commands.